Coding exercises on a programming-course site are graded by the site's own checker, written in PHP. The tutoring agent asks for a student's submission to be checked, the checker runs, and the developer now needs to get the outcome back to the agent.

In Claude Managed Agents the checker is a custom tool, requested through an `agent.custom_tool_use` event. Look at that event's `evaluated_permission` first: confirm an `ask` before running the tool, and never run or answer a `deny`. Once the tool has run, the PHP SDK returns its output as a `user.custom_tool_result` event:

```php
// $event is the agent.custom_tool_use event
$client->beta->sessions->events->send(
    $session->id,
    events: [
        [
            'type' => 'user.custom_tool_result',
            'customToolUseID' => $event->id,
            'content' => [['type' => 'text', 'text' => 'All 42 tests passed.']],
        ],
    ],
);
```

`customToolUseID` takes the ID of the requesting event, and `content` holds the output as a text block.